# Design note: model requests, web search and web fetch in Claude for Government

Claude Desktop on Claude for Government handles three kinds of outbound activity under different rules.

**Model requests.** These pass through the Claude for Government service on the way to the model endpoint. The service neither retains them nor logs request or response bodies, and chat transcripts are stored on the workstation, so Anthropic cannot view conversations.

**Web search.** Search is built in and needs no separate connector. Anthropic operates it inside the Claude for Government FedRAMP High boundary, with one exit: the call to the search provider's API, which is the one case where traffic egresses that boundary. Several measures surround that exit:

- Anthropic has a zero-data-retention agreement with the search provider.
- Search is not enabled until an administrator, while enabling the **Web search** card on the Config page, acknowledges a disclosure covering this data flow.
- **Require approval for each search** is on by default. Under that default, Claude turns the query into a generic, de-identified search request, shows the user the exact text, and the user approves it before it is sent.

This search path is specific to Claude for Government and differs from how search is configured in other Claude Desktop deployments.

**Web fetch.** In Chat and Cowork, fetching a web page is governed by the agency's egress allowlist, **Allowed network hosts** on the Config page. The check happens before the request is made and repeats for every hop of a redirect. Matching uses the host's name rather than the address that the name resolves to.